**I never configured anything for thinking mismatches, yet `thinking_mismatch_allowed` turned up for one of my Claude API calls. Did I get permission to edit history?**

It is not a permission you can rely on. Preserved thinking has a prefix check, which tests whether the conversation before a replayed `thinking` block is unchanged. When `prefix_mismatch_behavior` is left unset, the default can be to only record that check, and `thinking_mismatch_allowed` is how that shows up. A later request can be rejected with a 400 instead, and the defaults differ by model and by surface. Give `prefix_mismatch_behavior` an explicit value in production, monitor the entries or the 400s, and fix the edits to earlier history.